The Inkbox connector, which gives an AI assistant its own email address and inbox, shows eleven email tools on its Claude marketplace listing:

```
inkbox_email_attachment_get
inkbox_email_attachment_upload
inkbox_email_delete
inkbox_email_flags_update
inkbox_email_forward
inkbox_email_get
inkbox_email_reply
inkbox_email_reply_all
inkbox_email_send
inkbox_email_thread_delete
inkbox_email_thread_get
```

As their names show, they cover sending, replying, forwarding, retrieval, deletion, flags, threads and attachments. Inkbox states that it sends nothing on its own.